**Vendor evaluation notes: putting an LLM gateway in front of Claude**

Our application returns thinking blocks to Claude models with preserved thinking. Those requests get a prefix check, which tests whether the `system` prompt, `tools`, and messages ahead of each block are still what Claude saw. These notes list what to confirm before we adopt a gateway.

**What our own code already does.** It follows the three habits of an append-only integration. Assistant turns go back unmodified. We construct `system` and `tools` a single time per conversation and resend that copy with every request. Updates are added as a new last message and are never moved or removed afterward.

**Why the gateway matters.** Those habits exempt us from prefix check work only while nothing rewrites our requests in transit. A gateway, like a proxy or a library, sits exactly there. During the trial, capture what our application sends, capture what the gateway forwards, and compare the two.

**A second condition.** One of our agents uses the MCP connector. For that agent, the habits are enough only if our code also pins the tool list of each MCP server.

**Routing targets.** The gateway can route to several clouds. Prefix checks are listed as stable on all of these platforms:

- Claude API
- Claude Platform on AWS
- Amazon Bedrock
- Amazon Bedrock (bedrock-runtime)
- Microsoft Foundry
- Claude Models on Google Cloud (Anthropic managed)
- Claude Models on Google Cloud (Google managed)

**How not to grade the trial.** A run with zero 400 errors isn't sufficient evidence. Whether a failed check is reported as a 400 error varies by model, so some failures can come back with no error. We keep handling for both outcomes in our client and rely on the request comparison for the verdict.